`organization_id`, the query parameter that names the organization to read on the Claude API's Get Plugin Version endpoint (`GET /v1/organizations/plugins/{plugin_id}/versions/{version}`, Claude Enterprise organizations only), is optional in general but has one exception. A key with no organization of its own must always pass it. The value is the organization's UUID or its `org_`-prefixed ID.